Owen is finishing a lookup tool for a newsroom archive. Articles already load into two indexes, and now he must write the single function that takes a reporter's question and hands back one ordered list.

His template is the `search` method of the Python `Retriever` class in Claude Academy's course Building with the Claude API:

```python
def search(self, query_text: str, k: int = 1, k_rrf: int = 60):
```

`query_text` is the query string, `k` defaults to 1, and `k_rrf` defaults to 60, the value often used for the constant in reciprocal rank fusion (RRF). RRF scores a document by summing `1 / (constant + rank)` over all rankings. The course outlines the body in four steps: get results from all wrapped indexes, track each document's rank across those indexes, apply the RRF scoring formula, and return the merged results in sorted order.